**Claude in Chrome: connecting to Claude Desktop or Claude Code**

The Claude in Chrome extension connects to both Claude Desktop and Claude Code. When either connection fails, the first step is to restart or update the Chrome extension itself. For a failed connection to Claude Code there is a further step on the other side: restart or update Claude Code.